Couples using a wedding-planning site should get a first draft of their invitation wording from Claude. The site's Java developer has the key set in `ANTHROPIC_API_KEY` and now needs the smallest piece of code that asks a question and gets an answer.

With the Anthropic Java SDK this takes two steps. First, `MessageCreateParams.builder()` assembles the request: `maxTokens(1024L)` sets the maximum tokens as a `long`, `addUserMessage(...)` supplies the user's text, `model(...)` picks the model, and `build()` finishes it. Second, `client.messages().create(params)` sends the request to the Claude API and returns a `Message`.

```java
AnthropicClient client = AnthropicOkHttpClient.fromEnv();

MessageCreateParams params = MessageCreateParams.builder()
    .maxTokens(1024L)
    .addUserMessage("Hello, Claude")
    .model(Model.CLAUDE_OPUS_5_6)
    .build();

Message message = client.messages().create(params);
```

Once the greeting works, the developer replaces `"Hello, Claude"` with the invitation prompt. The application should keep a single client and reuse it across requests.